A mobile game studio lets Claude work in Slack with access to some code repositories and outside tools. The platform lead is building an internal page that answers one question: where in Slack has each group of that access been handed out?

In Claude Tag, such a group is a Claude Tag Bundle, a named set of access such as connectors and repositories. The Claude Tag API, in beta and available to Claude Enterprise organizations only, shows where each Bundle is attached. The lead calls List Bundles to get the Bundles, then lists each Bundle's targets, which are its attachments to channels and workspaces.

His page needs a caveat. Targets don't show all of Claude's access: a Bundle attached to anything other than a channel or workspace, such as the organization-wide Slack defaults, has to be checked in claude.ai.